The approval-gates rules of the Claude for Manufacturing plugin, kept in `shared/approval-gates.md`, define the scope of an approval tightly. An approval covers exactly the item that was shown to the user, along with its details. It never extends to an item the user has not seen. That limit holds even when the user phrases the approval broadly, with words like "all" or "same for everything."